**Q: My project doesn't look like basic science, a new tool or an invention. Am I stuck picking the closest one anyway?**

No. The Optimization Function Selection reference (Skill 3) of the scientific-problem-selection skill, part of Anthropic's bio-research plugin in the knowledge-work-plugins repository, offers three standard frameworks for judging impact: basic science, technology development and invention. Its Phase 4 accepts that these sometimes don't fit and lets you propose an alternative or custom metric. It names four situations where that makes sense: your work addresses a specific underserved need, the standard metrics miss your core value proposition, you are working in an emerging area without established norms, or your work crosses traditional boundaries.